**Our designer mocked up a panel where users watch Claude's reasoning unfold before the reply shows. Is that buildable on the Claude API, and what's it called?**

Yes. The pattern is called streaming thinking summaries: your application shows a summary of Claude's thinking as it arrives, and then shows the answer. Tell the designer that the panel holds a summary rather than the full thinking.

Showing it adds nothing to the bill. Writing the summary has no charge, and the bill is the same for every `display` value, because the full thinking is billed as output tokens either way. If the panel should also report how many tokens went to thinking, read `output_tokens_details`, which arrives only in the final `message_delta` event.